**Do I have to enable a telemetry destination before I can send it a test on the Claude API?**

No. A disabled telemetry destination can be tested too, with the same Claude API call used for any other destination:

```
POST /v1/organizations/telemetry_destinations/{destination_id}/test
```

The API sends one span named `anthropic.test` with the destination's registered headers and reports `success` or `failure` in `result.type`. This lets you find out whether the destination answers with a 2xx status while it is still disabled. The test does not change the destination's `state`, so a disabled destination stays disabled afterward, whichever way the test turns out.